**One background task, one foreground loop**

Running a Claude Managed Agents turn with SDK-executed custom tools in Python takes two concurrent pieces. The foreground piece is the developer's event loop, here called `follow_session`. The background piece is the session tool runner, started through `until_done()` and cancelled once the foreground finishes. An `asyncio.TaskGroup` (Python 3.11 or newer) holds the arrangement together:

```python
client = AsyncAnthropic()
runner = client.beta.sessions.events.tool_runner(session.id, tools=[run_tests], max_idle=None)
async with asyncio.TaskGroup() as group:
    running = group.create_task(runner.until_done())
    await follow_session(client)
    running.cancel()
```

These lines sit in an `async def main()` that `asyncio.run(main())` launches; `run_tests` stands for the custom tool's implementation.